**Designing a database table that links our internal teams to Claude Enterprise custom roles. Names are more readable, so I'd like the role name as the foreign key. Bad idea?**

Yes, key on the role's `id`, a value like `rbac_role_01CdEfGhIjKlMnOpQrStUv`. That is the field meant for a lasting reference.

The name, which the Admin API returns in `display_name`, is less dependable. For a role provisioned by Anthropic, `display_name` can differ from the label that claude.ai shows, and Anthropic might change it. A name copied from the claude.ai interface may therefore never match, and one that matches today may stop matching.

You can keep readability by looking the name up from the stored ID when you display it (Python SDK, `read:members` scope):

```python
client = anthropic.Anthropic()

role = client.beta.organization.rbac_roles.retrieve("rbac_role_01CdEfGhIjKlMnOpQrStUv")
print(role.display_name)
```